**Q: Which tags go on deadlines and legal conclusions in `/chronology`? And what if a limitations window has none?**

In the `/chronology` skill from Anthropic's litigation-legal plugin, each legal conclusion, deadline or computed date carries a provenance tag showing its origin. There are four possibilities:

- `[computed from: <rule cited with tag>]`
- `[model knowledge — verify]`
- `[user provided]`
- a research-connector tag, if the material was retrieved in the current session

In the first form, the rule being cited carries a tag of its own. For a statute-of-limitations window that appears with no tag at all, the skill sets a default: it is treated as `[model knowledge — verify]`, meaning it should be checked.